**Q: What's left to me that matter-workspace doesn't handle?**

The `matter-workspace` skill in Anthropic's litigation-legal plugin names four things that it does not do.

- **Conflicts checks.** These are the practitioner's or firm's job, and the intake captures only what you declare.
- **Retention enforcement.** Closing a matter archives it without deleting it, and retention policy is out of scope.
- **Auto-routing outputs.** The substantive skill doing the work decides where to write. `matter-workspace` tells it which folder is active, not what to put there.
- **Judging whether cross-matter access is appropriate.** The skill reads the `Cross-matter context:` flag in the practice-level CLAUDE.md, which governs reading across matter folders, and obeys it.